**Failed now, may pass later: recognizing a passing condition**

An unchanged marketplace can fail validation once and might pass on a later attempt when the cause was temporary. In the Plugins API for Claude Enterprise, the report code identifies those cases. Four concern the host: `marketplace_host_unreachable`, `marketplace_host_timeout`, `marketplace_host_server_error`, and `marketplace_host_rate_limited`. `marketplace_repo_access_denied` is treated as transient as well, along with `marketplace_validate_network_error` and `marketplace_sync_transient_fetch_budget_exhausted`. The last one, `marketplace_validate_deadline_exceeded`, is only usually transient. A retry is not guaranteed to work.